AI Governance Legal is a Claude plugin from Anthropic's set of 12 practice-area legal plugins. It triages AI use cases against a team's governance tiers, runs impact assessments, reviews vendor AI terms, and can draft a starting AI policy. IP Legal, in the same set, conducts trademark clearance and freedom-to-operate triage, drafts and responds to cease-and-desist letters, handles DMCA takedowns and open-source compliance, and screens invention disclosures.